**Q: Say I ask for a vendor review and mention I'll send it to a company-wide list. What is the commercial-legal plugin supposed to do with that?**

The vendor-agreement-review skill in anthropics/claude-for-legal counts company-wide lists among the destinations that waive privilege. When a destination looks outside the privilege circle, meaning the group within which the protection holds, Claude is to flag it and offer three options: (a) the privileged version for legal only, (b) a sanitized version for the broader channel, or (c) both. The skill also warns against one specific mistake: silently applying a privileged header and then helping paste the memo somewhere the header won't protect it.